While auditing her team's automation, a DevOps contractor finds a nightly job that adds certificates to a tunnel through the Claude API and archives old ones. She wonders whether any part of that job depends on calls Anthropic has retired from favor.

All four tunnel certificate endpoints in the beta Organization API are marked Deprecated:

```
POST /v1/organizations/tunnels/{tunnel_id}/certificates
GET  /v1/organizations/tunnels/{tunnel_id}/certificates
GET  /v1/organizations/tunnels/{tunnel_id}/certificates/{certificate_id}
POST /v1/organizations/tunnels/{tunnel_id}/certificates/{certificate_id}/archive
```

In order, they are Create Tunnel Certificate, List Tunnel Certificates, Get Tunnel Certificate and Archive Tunnel Certificate. Creating and listing share one path and differ only by HTTP method, while fetching or archiving one certificate adds its `certificate_id`. Both halves of the contractor's job, creating and archiving, therefore use deprecated endpoints, and she should flag that in her audit report.